Halfway through moving a municipal parking app from Claude Opus 4.5 to Claude Opus 5.6, a Python developer has deleted the beta headers that are no longer needed. The plain question-and-answer requests now opt in to nothing, yet they still use the call that was chosen back when they did.

One step remains. In a migration from Claude Opus 4.5 or Claude Opus 4.1, once a request uses no beta feature, send it with the SDK's standard Messages method:

```python
response = client.messages.create(...)
```

The test is applied per request. The app's permit-appeal agent uses a task budget, a beta feature that needs the `task-budgets-2026-03-13` header, so that request still uses a beta feature and isn't covered by the advice. The simple questions about meter hours use none, and they move to the standard method.